A compiler team's benchmarking agent uses Claude Mythos 5. Each benchmark suite runs for minutes, and quick file lookups called at the same time are stuck behind it. The team also intends to host the agent on AWS.

Async tools on the Messages API remove the blocking: the app declares the wait tool in `tools`, gives the benchmark call a `tool_result` block whose `status` is `"running"`, and sends the numbers later. On AWS, the choice for this model is narrow. Amazon Bedrock lists Claude Mythos 5 for async tools, while Amazon Bedrock (bedrock-runtime) and Claude Platform on AWS don't.

Outside AWS, Claude Mythos 5 supports the feature on the Claude API, on Claude Models on Google Cloud (both Anthropic managed and Google managed), and on Microsoft Foundry (hosted on Anthropic). Microsoft Foundry (hosted on Azure) doesn't list it.